**Q: I came across something called "AWS MCP" in the Claude marketplace. I'm new to all this, so what is it?**

"AWS MCP" is the Claude marketplace name for the AWS MCP Server, and its tagline is "Give agents secure access to AWS via MCP". MCP, the Model Context Protocol, is the route by which the agent reaches AWS. The listing describes the AWS MCP Server as a managed server. Through it, an agent can search AWS documentation and retrieve service information. After authenticating with your existing IAM credentials, the agent can also execute AWS API calls, run Python scripts in a sandboxed environment, and follow curated skills. The listing offers an "Add to Claude" button.